**The image resize rule in the Claude API**

The resize rule for oversized images picks the largest size that preserves the aspect ratio and fits two limits at once: the maximum long edge and the maximum visual tokens, counted as `ceil(width / 28) * ceil(height / 28)`. Claude 4.7 and later models allow 2576 px and 4784 tokens, and all other models allow 1568 px and 1568 tokens. For most photos and screenshots the token limit decides the outcome. The resized dimensions should therefore be computed against both limits, since scaling to the edge limit usually gives the wrong size.